**`ttlMs`, `cacheScope` and planned ETags in MCP**

`ttlMs` and `cacheScope` are caching fields in the Model Context Protocol (MCP). The protocol revision that was most recent as of the 2026-11-16 roadmap added them to list results and resource reads through Specification Enhancement Proposal SEP-2549. The roadmap assigns the Transports Working Group to extend this caching approach with support for ETags, which should allow versioning the results of primitives, in particular tool calls. ETag support is a plan and may be delivered differently or deferred.